`ant apply --yes quickstart-agent.md` turns a Markdown file into the starter agent for self-hosted Claude Managed Agents. The file has frontmatter, the block between the `---` lines, that sets the name, the model and the tools. A one-sentence body follows it.

```markdown
---
name: Quickstart agent
model: claude-opus-5-6
tools:
  - type: agent_toolset_20260401
---

You are a helpful assistant.
```

Save the file first, and then run the command in the terminal where the `ant` CLI points at your server.